# Upgrade memo: integrations added to Claude Code, December 16 to 19, 2025

To the team: four Claude Code releases within four days changed how the tool connects to Bedrock, the browser, VS Code and the Language Server Protocol. They are summarized here in release order, with a note on who is affected.

**December 16, version 2.0.71, for Bedrock users.** Token counting and inference profile listing began to respect the environment variable `ANTHROPIC_BEDROCK_BASE_URL`. The change was listed for Bedrock only.

**December 17, version 2.0.72, for Chrome users.** Claude in Chrome arrived as a beta feature. It let you control your browser directly from Claude Code, and it worked together with the Chrome extension at https://claude.ai/chrome.

**December 19, version 2.0.73, for VS Code users.** Tab icons gained colored badges. Orange signaled an unread completion, and blue signaled a pending permission. If a tab shows blue, there is a permission to answer.

**December 19, version 2.0.74, for code navigation.** A new LSP tool, named for the Language Server Protocol, brought code intelligence features. The examples listed were go-to-definition, find references and hover documentation.

Note that two of these versions share a date. An installation at 2.0.73 has the VS Code badges but predates the LSP tool, which came in 2.0.74. The installed version is printed by `claude --version`.